A sales coach reviews a list of opening questions and worries that they could be asked of any firm in the industry. She wants a simple check.

The Sales/BD (business development) template in the S&P Global plugin's tear-sheet skill has a validation test for its conversation starters, the suggested opening questions. Before finalizing each one, Claude verifies that it contains at least one specific number, date, product name or initiative name drawn from the tear sheet. A question that could apply to any company in the sector fails.

The template's generic example is "How are you thinking about AI?" Its specific example is "Your CEO mentioned $1B in AI investment since 2018 and 20% adoption of the iLEVEL auto-ingestion feature — how is that changing your analysts' workflows?" The second is specific and, in the template's words, demonstrates preparation.